**Troubleshooting: no extracted values from an image-plus-tool request**

*Situation.* Python code sends an image and a custom tool to the Claude API through the `anthropic` SDK, expecting structured fields, and does not find them. The checks below compare it with the Claude Cookbook's vision-with-tools recipe, which extracts nutrition label data with `claude-opus-5-5`.

*Check where the code looks.* The values are in the `tool_use` content block, which is Claude's request to call the tool. The recipe tests the stop reason, searches the content for that block, and reads `.name` and `.input`. It also has a branch for a response with no tool call.

```python
if response.stop_reason == "tool_use":
    block = next(
        (b for b in response.content if b.type == "tool_use"), response.content[-1]
    )
    if block.type == "tool_use":
        print(block.name)
        print(block.input)
else:
    print("No tool was called. This shouldn't happen!")
```

*Check how the file was encoded.* The recipe reads raw bytes by passing `"rb"` to `open`, runs them through `base64.b64encode`, and finishes with `.decode("utf-8")` so that the image data is a string.

```python
with open(image_path, "rb") as image_file:
    binary_data = image_file.read()
base64_string = base64.b64encode(binary_data).decode("utf-8")
```

*Check the message layout.* One user message holds both pieces in its `content` list, with the image leading and the instruction following.

```python
"content": [
    {"type": "image",
     "source": {"type": "base64", "media_type": "image/png", "data": base64_string}},
    {"type": "text",
     "text": "Please print the nutrition information from this nutrition label image."},
]
```